# Three Jobs Outside demand-intake, and Where Each One Belongs

In the litigation-legal plugin of Anthropic's claude-for-legal repository, the `demand-intake` skill collects parties, facts, legal basis, leverage and privilege filters ahead of a demand letter. Its instructions also name three tasks that it leaves alone. The table compares them.

| Task | Where it belongs | What demand-intake does about it |
|---|---|---|
| Writing the letter | The `demand-draft` skill | Saves an intake file for that skill to read |
| Deciding whether to send | Not with this skill | Accepts a decision against sending as a valid result |
| Running the conflicts check | The matter-intake workflow, or somewhere outside the skill | Raises a flag when the counterparty is a customer or known entity |

**Drafting.** Intake and drafting are kept apart on purpose. The gap lets counsel stop before a letter exists in order to collect business input, consult outside counsel, or make an insurance tender.

**Sending.** The skill notes that some sessions finish with "actually, don't send — let's negotiate directly." It calls that a valid outcome and holds that the intake record remains valuable even though no letter goes out.

**Conflicts.** This is the one exclusion that comes with a conditional duty. If the counterparty is a customer or a known entity, Claude is told to flag that the demand should clear conflicts before it is sent, following the plugin's configuration file:

```
~/.claude/plugins/config/claude-for-legal/litigation-legal/CLAUDE.md
```

The flag is a reminder that the check is needed. The check is carried out elsewhere.